A trip-planning assistant holds long conversations through the Claude Messages API. To save money, its developer lowers how hard the model works on small-talk turns and raises it for itinerary building, changing the request-level setting from turn to turn. Costs go up instead of down.

The setting she is flipping is the top-level effort. On the Messages API, top-level effort shapes the rendered prompt, so changing it mid-conversation can invalidate all or part of the prompt cache, the stored prompt prefix that later requests reuse.

She can look for the symptom by comparing `cache_read_input_tokens` on turns that follow a switch with turns that keep the same effort. Holding the top-level effort constant through a conversation avoids this invalidator. If effort has to vary, the per-message form of effort keeps the cache, though only on the models and `thinking` settings that accept it.